**Covering every route by which an agent gets triggered**

An agent in a Claude Code plugin can start reactively, because a user asks for it, or proactively, because the assistant invokes it itself. One intent can also be worded in several ways, and some situations call for not using the agent at all. Anthropic's plugin-dev agent-development skill advises addressing all of this: both triggering modes, varied phrasings, and specific statements of when the agent does not apply, with two to four trigger scenarios named in total. The place for this text is the agent's `description` field.